**Checking a number before I repeat it: the Indonesian legal platform from the Claude Code Hackathon reached over a million articles?**

Yes, that is the figure claimed in the description of the Code w/ Claude 2026 Tokyo session given by Ilham Firdausi Putra of Pasal.id. It says the project went "from idea to 1M+ structured articles and national press coverage." When repeating it, keep the wording "structured articles" and attribute the number to the session description. The same description says the platform was built with Claude Code by a solo developer in one week at the Claude Code Hackathon, and calls it a national legal platform for 280 million Indonesians. National press coverage is the second outcome it names alongside the article count.